**Q: I'm not a developer, I work accounts all day. Am I right that the Salesforce connection in Claude is meant for people like me too?**

Yes. The Claude marketplace listing for the Salesforce plugin (Salesforce Headless 360, marked Beta) names knowledge workers as one of its audiences. It says that with the Salesforce MCP Server they can ask about pipeline, summarize cases, create campaigns and draft updates. They can also reason across accounts, opportunities and more. The listing describes all of this work as "grounded in real Salesforce data," and it says the access takes place without leaving the chat. Someone who manages accounts could, for example, ask for a summary of a case or a draft update on an opportunity.